An IT admin at a Claude Enterprise organization with Zero Data Retention (ZDR) for Claude Code who wants to know what artifacts will actually offer has two gaps to plan for. People working in Claude Code will not get artifacts there, and one type is excluded. Most artifact types function for these organizations, per Anthropic's changelog, and the excluded one is Claude Docs.